Every quarter, Silvia retypes numbers from the Claude for Government Analytics page into a spreadsheet, and months later nobody remembers which dates or time zone an old sheet covered.

The page's **Download** menu, available outside the **Breakdown** tab, saves the usage and credit figures as CSV files. Choosing **All** downloads a ZIP archive of the current view, with one CSV file per table. The other entries in the menu download one table each.

For Silvia's filing problem, **All** is the better choice, because the ZIP archive includes an `export_info.csv` file that records the export's context. It notes when the export was made, the organization, the view, the window and its date range, and the time zone the dates are in. Keeping that file beside the data answers those later questions.